The Binder Gauntlet guide, kept in Anthropic's `anthropics/life-sciences` GitHub repository, covers the design and checking of de novo miniprotein binders, taking a user from a public target structure to a shortlist of designs ready for design review. It ships a skill named `binder-gauntlet`. The guide instructs Claude to run that skill's cheap checks at every selection round of a design session, not only once at the end.